**`cmek_key_disabled` and `cmek_key_network_blocked`**

`cmek_key_disabled` and `cmek_key_network_blocked` are two error codes that the Claude API's Download File endpoint can return. Both come with HTTP status 400. The endpoint is `GET /v1/files/{file_id}/content` in the beta Files API, and it downloads a file's content. Each code is reported as the value of `error.details.error_code` in the response body.